Orders for fresh satellite images usually come back within 20 minutes, but now and then the provider drops one silently. In a mapping startup's assistant, Claude has told the analyst that the order is in progress and finished its reply. The backend then sits on the conversation indefinitely.

This backend uses async tools on the Claude API: a slow custom tool call gets a running result first and its output later. When Claude's response has a `stop_reason` of `end_turn` while such a call runs, the application is the one waiting, with no wait call to answer. It should set its own limit on how long to wait.

Choose a limit longer than the slowest tool takes, so above 20 minutes here, which leaves healthy orders time to finish. Once the limit passes, end the calls that are still running.